# Self-test: diagnosing Linked billing problems

Linked billing is the beta Claude Platform OAuth feature through which an operator's app bills Claude API requests to a customer's Claude organization. Answer each item before reading the solution.

**1. A federation rule has an empty audience field. What audience must the JWT carry, and where does the SDK find it?**
It must carry `https://api.anthropic.com`, the value that a blank rule expects. The SDK and CLI load it from the file named by `ANTHROPIC_IDENTITY_TOKEN_FILE`.

**2. Can that JWT double as the client assertion sent to `auth.claude.com`?**
Usually not. The assertion's audience has to be the app's **Expected audience**, which usually differs from what a blank rule expects. Obtain one JWT for each audience from the identity provider.

**3. A code exchange timed out, the retry returned `invalid_grant`, and the customer isn't linked. What comes next?**
Restart the flow from the pushed authorization request.

**4. A request without `billing_policy` is refused with `linked_billing_required`. Why?**
Omitting `billing_policy` means that the operator pays, and Anthropic has limited this organization to billing customers. Setting `bill_to` to `"self"` gets the same refusal.

**5. Ten minutes after a customer-billed test request, the operator's User profiles page hasn't moved. Is billing broken?**
That delay proves nothing. The page updates about once an hour, and a request can need a few hours to show up. The customer's Linked platforms page is faster for one figure: spend against the cap appears within about a minute. The app's monthly cost and usage on that page refresh only every few hours.